Project subagents in Claude Code live in `.claude/agents/` and suit subagents that are specific to one codebase. Check them into version control so your team can use them and improve them together. User subagents live in `~/.claude/agents/`; they are personal and available in all your projects. To narrow a user subagent to a single project, move its file from `~/.claude/agents/` into that project's `.claude/agents/` directory.